**Manual stdio setup of the Managed Agents TypeScript MCP server**

The stdio path of the Claude Managed Agents TypeScript MCP server quickstart (anthropics/claude-quickstarts) can be set up by hand in three steps: authenticate, create the environment and record its ID, then register the server.

```bash
ant auth login            # or put ANTHROPIC_API_KEY in .env (cp .env.example .env)
printf 'CLAUDE_ENVIRONMENT_ID=%s\n' \
  "$(ant beta:environments create --transform id --raw-output < environment.yaml)" >> .env
claude mcp add managed-agents -- bun --env-file="$PWD/.env" run "$PWD/src/server.ts"
```

The middle command builds the environment from `environment.yaml` and appends its ID to `.env` as `CLAUDE_ENVIRONMENT_ID`.